Joining all of a protocol's sections into a final document is deferred to Step 5, according to a note in the Step 4 instructions of Anthropic's clinical trial protocol skill (life-sciences repository on GitHub). Before that, Claude is told to draft Sections 8, 9, 10 and 11 in sequence, feeding the sample size calculation results into Section 9. Those four sections alone are written out, and Claude then verifies that the write worked. The file they go into is `waypoints/04_protocol_operations.md`.